**Where to put a rate table for a number-only answer**

*New here. I ask Claude Sonnet 5.6 for just the total, then append our rates as a system message. Good pattern?*

Avoid it on Claude Sonnet 5.6. When a question asks for only a calculation's result, a mid-conversation system message (a `role: "system"` entry in the Messages API `messages` array) placed right after it can lead to a wrong answer. This applies whether the message holds instructions or reference text such as your rates. Put that text ahead of the question, inside the same user message:

```json
{
  "role": "user",
  "content": "Rates: weekday 42 per hour, weekend 57 per hour.\n\nWhat is the total for 13 weekday and 6 weekend hours? Give only the number."
}
```